Before payroll setup, a print shop owner has to state how a newly hired designer is classified, and she honestly cannot tell whether the arrangement makes him staff or an independent worker. She hopes Claude will just choose. The hiring-screener skill in Anthropic's small-business plugin tells Claude not to. When employee-versus-contractor or exempt-versus-non-exempt status is genuinely unclear, its gotchas file instructs Claude to "say so and point at their accountant rather than picking one."

The file's reasoning is that classification, like pay rate and start date, has legal and tax consequences, and a misclassification found six months later is expensive. The plugin's README likewise states that it does not provide financial, tax, legal or HR advice. Following the skill, Claude tells the shop owner that the classification is unclear and directs the question to her accountant.